**Is `model` just a string on a Bedrock agent? My parser for the archive response treats it as one.**

Anthropic's example shows an object, so the parser needs to go one level deeper. The sample response for the beta Archive Agent endpoint for Claude Managed Agents on Amazon Bedrock (`POST /anthropic/v1/agents/{agent_id}/archive`) contains:

```json
"model": {
  "id": "us.anthropic.claude-sonnet-5-5",
  "effort": {
    "type": "low"
  },
  "inference_geo": "inference_geo",
  "speed": "standard"
}
```

The model identifier sits in `id`, here `us.anthropic.claude-sonnet-5-5`. Beside it are `effort`, itself an object such as `{"type": "low"}`, an `inference_geo` field, and `speed`, shown as `"standard"`. These are sample values, and the `inference_geo` value simply repeats the field's name.